A message request on the beta side of the Anthropic Rust SDK can come back as a single message or as a stream of events, and the choice is made by picking the method. To receive a `BetaMessage`, call `client.beta().messages().create`. To receive an `EventStream<BetaMessageStreamEvent>` instead, call `client.beta().messages().create_stream`. The request type is `MessageCreateParams` either way, and the endpoint behind both calls is `POST /v1/messages`.

```rust
// params is a MessageCreateParams; streaming form
client.beta().messages().create_stream(params).await
```